At a three-person design studio, Olu handles the technical decisions alongside his client work. A colleague has proposed letting an AI agent operate one of the studio's Macs, and Olu has two questions before agreeing: how much there is to set up, and under what license the software comes.

The Claude marketplace listing for MacOS-MCP answers both under the heading "Lightweight and Open Source." On setup, it describes MacOS-MCP as needing minimal setup, delivered as a focused Python package. On licensing, the MCP server is released under the MIT license. Minimal setup still comes with prerequisites, and Olu should check them: Python 3.11 or higher, macOS 12 or higher, the UV package manager, and Accessibility permissions for the terminal or application running the server. MacOS-MCP uses UV to run the package in a managed Python environment.